"Failed SSO attempts show a clear error message" is an acceptance criterion that describes what a user sees when single sign-on fails, without saying how engineers build it, and it can be tested apart from other criteria. Those two properties, being specific about expected behavior rather than implementation and being independently testable, are what the write-spec skill in Anthropic's product-management plugin asks of acceptance criteria. The line itself comes from the skill's example checklist.